**The warning that starts on January 6, 2027**

Users of Claude Desktop 19.9903.1 or later on an LLM gateway see a warning beginning January 6, 2027, if Auto mode is allowed while `inferenceGatewayAutoModeServerChecks` has the value `false`. Two changes make it go away: deleting the key after the gateway passes the Auto mode check test, or switching off **Allow Auto mode**. An admin who needs more time can suppress the warning up to 24 hours before Claude Code's built-in safety check ends (February 16, 2027) by setting `disableConfigDeprecationWarnings` to `true`.